A budget analyst asks whether a hiring plan was approved. The approval came with a condition, and a one-word yes would mislead him. He also needs to judge whether the underlying threads are worth opening. The knowledge-synthesis skill in the enterprise-search plugin, from Anthropic's knowledge-work-plugins repository, merges search results from company tools into one answer, and its summarization rules limit what a summary may drop.

Claude is told to "Preserve important nuance and caveats," so the condition stays in the answer. It is told to "Include enough detail that the user can decide whether to dig deeper," which gives the analyst a basis for choosing his next step. A further rule depends on volume: "Always offer to provide more detail if the result set was large." The skill defines a large result set as 15+ results, and its template for that tier ends with "Want me to dig deeper into any specific aspect?"